A florist's online shop suggests wording for gift cards. The developer picked `claude-haiku-4-5` because it was short, then told the owner that the model behind the suggestions was guaranteed to stay put.

The guarantee does not reach that name. On Claude Platform, a model ID identifies a pinned version whose underlying model remains constant for the ID's lifetime. `claude-haiku-4-5` is a convenience alias, one of the shorter names that the Claude API accepts for the Claude 4.5 models. An alias resolves to the most recent dated snapshot within its minor version, so it sits outside that promise.

To keep his word, the developer switches the setting to the dated ID of Claude Haiku 4.5:

```text
claude-haiku-4-5-20251001
```

The similar-looking IDs of the 4.6 generation and later, such as `claude-sonnet-4-6`, are snapshots themselves and are covered by the guarantee.